**No refusal message to scrub from the draft**

A legal-memo drafting tool on claude-opus-5 tries to cut the refusal explanation out of a partial answer with a regular expression before handing the draft to another model. The pattern keeps deleting real text.

The pattern isn't needed. With fallback credit on Claude Platform (beta, header `fallback-credit-2026-07-01`), when a refusal's token can continue the response, `content` holds only the model's output, and the explanation sits in `stop_details.explanation`. Before sending `content` back on the retry, the tool makes three changes, in this order:

1. Leave out each client `tool_use` block that has no `tool_result`.
2. Leave out a `fallback` block from an earlier server-side fallback. Keeping it in place requires sending a `server-side-fallback` beta, which the block needs.
3. If the last block is `text`, strip its trailing whitespace.